# Glossary: message, wait, turn and idle

Four terms explain the rhythm of a Claude Managed Agents session with async tools (beta, header `managed-agents-2026-04-01`), where the agent starts scripts and those scripts call tools.

**Message.** Input that comes either from you or from inside the session. Three kinds come from inside: a subagent's reply, a follow-up from the primary thread, and the notice that a workflow run ended.

**Wait.** The agent's pause after a response that only starts scripts or that uses no tool. Three things end it: output from a script, the end of a script, or the arrival of a message. A call that becomes an MCP Task can end it as well. In two cases the agent skips the wait and continues right away: when a response that starts scripts is cut off, and when a script fails to start.

**Turn.** A stretch of work that lasts until no script is open, unless a stop ends it first. One turn can cover several messages. Suppose a script is still open and you send a correction; when the agent reads it, the existing turn continues. The limits on a turn therefore don't reset with each message, and they keep counting.

**Idle.** The state a thread enters with a stop reason. Two of them are:

- `requires_action`: a call waits on you, and nothing else can continue without an answer. The `stop_reason.event_ids` array lists every call that is waiting on you at that moment.
- `end_turn`: the agent is waiting with no script open and nothing left to read, or you interrupted it.

A wait and an idle thread are different things. While the agent waits, a script may still be computing, and the thread then stays `running`.